Passed, failed or not checked: those are the answers a simple Python post-edit check can give for the Claude API's text editor tool (`str_replace_based_edit_tool`). Only paths ending in `.py` are examined, by reading bytes (`"rb"`) and parsing them with `ast.parse`. Failures of type `OSError`, `SyntaxError` or `ValueError` are caught and returned as text. The function that does this is `verify_changes`:

```python
def verify_changes(file_path):
    """Run tests or checks after making changes."""
    try:
        # For Python files, check for syntax errors
        if file_path.endswith(".py"):
            with open(file_path, "rb") as f:
                ast.parse(f.read(), file_path)
            return "Syntax check passed"
        return "No checks defined for this file type"
    except (OSError, SyntaxError, ValueError) as e:
        return f"Verification failed: {e}"
```